**Q: My usual move when the logs are thin is to sprinkle in more logging and ship it. I've assumed that's basically free. Am I missing a downside?**

There are costs, according to Anthropic's October 2025 article "Fix software bugs faster with Claude." The article grants that adding logging statements and observability improvements yields valuable insights. However, getting that instrumentation running requires production deployments, which introduce risk and extend timelines, and debug logging impacts performance in high-traffic environments. Time is the other cost: Anthropic says the cycle of adding instrumentation, deploying it and waiting for the bug to reproduce often stretches debugging from hours to days.